Judges at a regional science fair want feedback drafts that weigh a student's report and a poster photo against the official rubric, with each comment tied to a rubric item. The developer was planning separate calls for each kind of material.

One user message in the Claude Messages API can carry everything. Top-level `search_result` blocks, which hold citable text with a source and title, may sit alongside any other content block. The usual pairing is search results plus a `text` question:

```json
[
  {
    "type": "search_result",
    "source": "https://example.com/rubric/method",
    "title": "Rubric: Experimental Method",
    "content": [{ "type": "text", "text": "Projects must identify a control." }],
    "citations": { "enabled": true }
  },
  { "type": "text", "text": "How well does this project meet the rubric?" }
]
```

A document block for the report and an image block for the poster join that array the same way. This freedom doesn't extend to tool results containing search results, and Managed Agents doesn't accept search results in `user.message` events.